**Decision guide: raise, cut, pause or hold an ad campaign**

This guide follows the Change Playbook of the ad-manager skill in Anthropic's small-business plugin. Frequency is the average number of times a person sees an ad, and CTR is click-through rate. Each action below still needs the owner's approval before Claude makes it.

**Raise the budget** when three conditions hold together:
- cost per result is stable or improving
- frequency is under 3
- the campaign has 30+ days of history

The step is no more than 20-30% at a time. Larger jumps reset the ad platform's learning, and results get worse before they get better. Claude is told to explain this, because the owner will otherwise ask why the budget is not simply doubled.

**Cut the budget** when either condition holds:
- cost per result is 40%+ worse than the trailing average
- frequency is above 4 with falling CTR

**Hold** when the campaign is under the minimum volumes set in the skill's `diagnostics.md` file. According to the playbook, no change is the right answer most weeks.

**Pause** only through an approval gate. The playbook calls pausing the safest change and the one owners most want, yet it stops lead flow. If the campaign is the only one producing results, Claude must never pause it, even when it looks expensive, without saying plainly that it is the only one working.

**Restart** with a warning. Turning a paused campaign back on is not free: it re-enters the learning period and performs worse for several days, and Claude is told to say so to the owner.